An online chess club is moving its game-analysis agents from self-hosted sandboxes to a setup where it also runs the service. Its runbook has a column headed "Anthropic handles this," and the volunteer admin plans to copy it over unchanged.

The column needs a new owner. The security model for self-hosted sandboxes still applies to self-hosted Claude Managed Agents, but whatever that model assigns to Anthropic becomes your responsibility. This includes:

- securing the server,
- hosting memory stores,
- detecting unusual usage.

The admin should go through each duty that the model gives to Anthropic and assign it to someone at the club. One more difference belongs in the runbook: where the sandboxes model suggests a separate workspace and environment per trust boundary, self-hosted Managed Agents requires a separate deployment (servers, database, and sandboxes) for each trust level.